One overview comment and a set of in-line comments on specific bugs are what a developer sees on a pull request after Anthropic's review agents finish. Three steps lie behind those comments. The agents search for bugs in parallel, check the bugs they find so that false positives are filtered out, and order them by severity. Opening a pull request triggers this sequence in Claude Code's Code Review.